The update `multiagent: {"type": "multiagent_20261001", "advisor": {"type": "disabled"}}` turns off the advisor of a Claude Managed Agents (beta) agent, the model its primary thread consults mid-turn. It is meant only for an agent whose `multiagent` block already has the `multiagent_20261001` type. An agent on the older `coordinator` type reads the same update as a change of type, and a change of type replaces the entire block. That agent's `agents` list is dropped, and `subagents` and `workflows` fall back to their defaults, both of which are on.